**Fewer tokens and better tool choice in an MCP host**

Showing a model a handful of relevant tools, instead of making it scan hundreds that have nothing to do with the task, can make its tool selection more accurate. It also cuts token usage dramatically. A Model Context Protocol (MCP) host achieves both by having the model search for tools, fetch the full definition of a chosen one and then call it. That sequence is the three-layer (catalog, inspect, execute) pattern of progressive discovery.